If a 20,000-word guide stops mid-sentence on Claude Platform on AWS, the rest can come from a second Messages API request instead of a fresh start. That holds for three Fable models (Claude Fable 5.2, 5.1, 5), four Opus models (Claude Opus 5.6, 5.5, 5, 4.8), three Sonnet models (Claude Sonnet 5.6, 5.5, 5) and Claude Haiku 5.5. Mythos models aren't among them. The capability is Resumable Messages, and its status on Claude Platform on AWS is beta.